**Q: My understanding is that in investment research Claude just reads and summarizes while someone sits at the keyboard. Is that right?**

No. Reading is one part of the job, but Anthropic's guide "The AI investment firm" lists three further things Claude can do in front-office research and diligence. It can update models, meaning the team's financial models. It can use connectors, its links to outside systems and data, to pull the data it needs. And it can run scheduled tasks overnight. The guide's example of overnight work is earnings night, when a scheduled agent reads the release, transcript and filings, updates the team's model and drafts a first-take note for the analyst to edit.